At a construction-scheduling firm, an internal admin page lists the outside sites configured for Claude in Slack. The designer wants green for sites that are permitted, red for those that are blocked, and amber for those that need a sign-off. The developer has been guessing the color from the hostname.

The Claude Tag Activity Feed states the type directly. The events `ccr_agent_proxy_rule_created` and `ccr_agent_proxy_rule_updated`, recorded when a domain entry is added or changed, include an `action` field. Its value is `allow` for an allow entry, `deny` for a block entry, or `require_approval` for an entry that requires approval. Map `allow` to green, `deny` to red and `require_approval` to amber. The value for a block entry is `deny`, so matching on the word "block" finds nothing. The Claude Tag API, currently in beta, is limited to Claude Enterprise organizations.